A retired ship's cook has typed up forty years of recipes in Markdown, the plain-text format that marks headings and lists with simple symbols. His daughter, who is proofreading, wants a copy she can correct in Word. His brother wants to read the collection as an electronic book. He would like to produce both from the one text he already has.

The Markdown to Word plugin in the Claude marketplace covers both requests. Its main output is a Word document: he pastes the Markdown and receives a .docx file for his daughter. The listing adds that "An EPUB book of the same text is possible too." EPUB is a book format for e-readers, and the plugin's description names Kobo and Kindle as examples of such devices. That version goes to his brother.